On an older installation of the Claude GitHub App, GitHub may show the prompt "Claude is requesting updated permissions." This happens when the App was installed before one of its permissions was introduced, and the approval has to come from an admin of the repository or of the organization. The permission in question is Webhooks (Read & Write), which automatic sync of a GitHub-synced plugin marketplace in a Claude Team or Enterprise organization depends on.